**Allowing Code Review through without inheritance**

A GitHub Enterprise Cloud organization with IP restrictions might choose not to enable IP allow list inheritance for installed GitHub Apps, or it might have another firewall to configure. It can still let in the Claude GitHub App, which Code Review for Claude Code uses on Team and Enterprise plans, by entering the ranges manually. The values to enter come from the published list of Anthropic API IP addresses.